A game studio generates quest dialogue overnight with Claude. The developer wrote no continuation loop, because the SDK picks up paused responses by itself. She now wants to make sure an unattended job cannot keep sending follow-up requests for one script all night.

The SDK is automatically resuming turns with Resumable Messages, a beta feature of the Claude API that uses the beta header `resumption-2026-10-08`. A resuming request continues a paused turn, and the API bills each request of the turn that it serves, retries included.

When the SDK resumes automatically, the control to set is the SDK's limit on resuming requests. That limit bounds how many continuations the SDK sends. Lowering `max_tokens`, `server_timeout_minutes` or a server tool's `max_uses` would not do the same job, since each of those limits one request only and not the whole turn.